**503 `overloaded_error` in linked billing**

In Claude Platform linked billing (beta), a 503 `overloaded_error` means that the Claude API couldn't confirm whether it can bill the customer. The request was neither served nor billed. A request that doesn't bill a customer can get the error too, when the Claude API can't read your organization's billing settings. Retry with backoff, and if the response includes a `retry-after` header, wait at least as long as it says.